For a runbook, the `documentation` skill in Anthropic's Engineering plugin specifies five elements. The runbook should say when to use it and list the prerequisites and access needed. It should then give a step-by-step procedure, followed by rollback steps and an escalation path.